To authenticate the worker that executes tools for a self-hosted Claude Managed Agents environment, open that environment's page in the Console and generate a key there. It starts with `sk-ant-oat01-`. A Python worker hands it over in two places, once to the client and once to the worker object:

```python
async with AsyncAnthropic(auth_token=environment_key) as client:
    worker = EnvironmentWorker(
        client,
        environment_id=environment_id,
        environment_key=environment_key,
        workdir="/workspace",
    )
```

This credential is called the environment key, and the variable that carries it is `ANTHROPIC_ENVIRONMENT_KEY`.